Among the patterns that the growth-pulse skill in Anthropic's Small Business plugin tells Claude to look for, two concern spend and leads. According to the skill, spend that rises while cost per lead also rises means the channel is saturating, not scaling. It also holds that strong lead volume paired with a falling win rate points at lead quality or response speed, and not at marketing.